Organization webhook endpoints (beta) can depend on the customer-managed encryption key (CMEK) of the organization's Default Workspace on Claude Platform. For any period in which Anthropic can't use that key, the dependent endpoints lose their events. CMEK doesn't remove the feature, though: organization webhooks stay available on the Claude API.